Omar, a technical writer, packaged his style rules as skills inside a plugin. He has read a few answers Claude gave with the plugin installed, and they looked fine, but he can't tell whether Claude would have done as well on its own.

Before submitting to the Claude plugin directory, he can settle this with a side-by-side test. He runs the plugin's skills on real prompts, such as the release notes and how-to requests he handles at work, and compares the output with what Claude produces without the plugin. The comparison matters because the directory's validation and scan check how a plugin is built and don't check whether it helps the people who install it. In Claude Code, `claude plugin eval` runs this comparison for the whole plugin.